**When Claude Desktop sessions need Git**

Running a Claude Desktop **Code** tab session in its own worktree depends on Git, so install it (Git for Windows on a Windows machine) and retry if it is missing. On Windows, a request for Git when no worktree is involved points to an old app: releases of Claude Desktop earlier than 1.49585.0 asked for it ahead of every local session, and the remedy is an app update. The message that signals missing Git reads "Git is required".